**Decision Guide: Choosing and Starting With Ads by Markifact**

This guide covers four questions a marketer might ask about Ads by Markifact, a Claude plugin made by Markifact.

*You advertise on Google, Meta and TikTok and are weighing separate connections.* An MCP (Model Context Protocol) connection gives Claude access to an outside service. Markifact's listing describes the plugin as "One ads MCP in place of a separate Google Ads MCP, Meta Ads MCP and TikTok Ads MCP", so it is presented as a single replacement for those three.

*You want to know who stands behind it.* The plugin carries the Verified developer tier. Verified plugins come from developers whose identity Anthropic has verified. The marketplace lists it in two categories, Marketing and APIs.

*You are new to the plugin.* Turn to its getting-started component, which is meant for onboarding or for guidance on the plugin's workflow. It explains how to use the plugin to discover and run marketing operations, choose connections and accounts, and work with files.

*You need a report or an audit.* The component named ads fits this case. It runs paid ads across platforms through Markifact, and reports and audits are among its intended uses, whether they cover one ad platform or several. An audit of LinkedIn Ads alone qualifies, and so does a report that spans Google Ads, Meta Ads, TikTok Ads and Microsoft Ads.